**Escalation reply: what must it contain, per the customer-support plugin?**

Five elements, according to the `/draft-response` skill in Anthropic's customer-support plugin (anthropics/knowledge-work-plugins). The reply acknowledges both the severity of the problem and the customer's frustration. It takes ownership, which the skill spells out as "no deflecting or excuse-making." It provides a clear action plan with a timeline, and it identifies the person accountable for the resolution. The fifth element is conditional: a meeting or call is offered if that is appropriate for the severity, so not every escalation reply includes one.